**Q: Our self-hosted runner machines don't have the GitHub CLI installed. Can Claude Code sessions there still call GitHub's API?**

They can under certain conditions. Claude Code 2.1.287 added a built-in `gh api` to the self-hosted runner. It is for sessions that use Anthropic-managed git, on macOS and Linux machines where the GitHub CLI is not installed. It is REST only.

Version 2.1.288 improved the runner's built-in command: a refused gh command now prints its `gh api` equivalent, `--paginate` follows every page of a repository's lists, and a nested `claude` no longer removes it.